Every month, a finance analyst named Tobias builds a spreadsheet analysis and then opens a blank slide deck to present it. He ends up explaining the same findings twice, once while doing the numbers and again while writing the slides, and he would like to do both in one sitting.

In Claude Cowork, Anthropic's desktop product for agentic knowledge work, Claude can work across Excel and PowerPoint. It carries context from one application to the other, so an analysis and the deck that presents it happen in a single session.

For Tobias, that means asking for the analysis in Excel and the presentation in PowerPoint as parts of the same piece of work. What Claude established while working on the spreadsheet is still in context when it turns to the slides, so he does not start over between the two.